Two things puzzle Kenji, a data engineer. The connectors he uses on claude.ai are missing when he lists his servers in Claude Code, with no explanation. And a long export that an MCP server runs in the background finishes with only a string of characters to identify it.

Claude Code 2.1.359 (January 5, 2027) addressed both. It made these commands say when a user's claude.ai connectors couldn't be loaded:

```bash
claude mcp list
claude mcp get
```

With that message, Kenji can tell a loading failure from an empty list.

The same release improved background MCP tasks, which are jobs that an MCP server works on in the background. While a task runs, `/tasks` shows the server's status message. When the task completes, that message appears in place of the raw task ID. Kenji opens `/tasks` to follow his export.